A platform engineer at a brokerage faces two requests. Analysts want an agent they can work with at their desks, while operations wants one running as a hosted service. He wonders whether hosting it removes people from the process.

Each of Anthropic's pre-built finance agent roles, such as Earnings reviewer or Month-end closer, can run in two ways. The first is as a plugin, an installable package of skills, subagents, and connectors, in Claude Cowork and the Microsoft 365 add-ins, for desktop use with a human in the loop. The second is via Claude Managed Agents in the Claude Platform, where a firm builds the agent and Anthropic runs it as a cloud service.

Anthropic's guide for the financial industry answers his concern: either way, analysts stay in the loop, reviewing, iterating on, and approving the agent's outputs before anything moves downstream.